# Questions and answers on storage and limits of Message Threads

Message Threads are a beta feature of the Messages API (header `message-threads-2026-08-12`). A request with the `thread` field lets the server hold the conversation briefly, so later requests send only new messages.

**Where does the conversation live between requests?**
In memory. The API encrypts the thread under a server-managed key and never writes it to durable storage.

**How long can the data remain?**
The API deletes a thread no more than 1 hour after its last use. The thread expires sooner than that, 5 minutes after its last request.

**Is the feature ZDR (zero data retention) eligible?**
No. Using threads, however, has no effect on your use of other features that are ZDR eligible.

**Can every organization use threads?**
No. Threads aren't supported for an organization that has HIPAA readiness enabled or one that has Inference hooks enabled.

**May I remove a file once a turn that used it has finished?**
Keep it. A thread stores a reference to each file, so every file that the conversation uses has to remain available.

**How do I measure the token count of a threaded conversation?**
Token counting doesn't support threads. Count your own copy of the full conversation, and include `system` and `tools` in what you count, even though continue requests leave those two fields out.

**Can I submit threaded requests through Message Batches?**
No. Message Batches are among the features that threads don't support, so batch requests go without `thread`.